**Your organization has access, but you are signed in elsewhere**

Belonging to an organization that already has access means there is nothing new to request: open the Claude Console, sign in, and change the active organization to the one that holds the access. Anyone whose organization lacks it asks their Anthropic account team instead. These are the routes into self-hosted Claude Managed Agents.